**Q: What happens when I mention @claude in a PR review comment? Does it fix the code or review it again?**

That depends on which setup your repository uses. With the claude-code-action running in your own CI, a reviewer or the PR's author can tag `@claude` on a review comment, and Claude addresses that comment and pushes the fix. The PR thread records both the request and the resulting change. This fix loop runs through the claude-code-action.

In the managed Code Review service, the comment to use is this:

```
@claude review
```

It requests a fresh review of the pull request instead of a fix. A team that wants Claude pushing fixes from review comments needs the claude-code-action.